# A pairing session on async tools and Amazon Bedrock

Two engineers were adding async tools, the Claude Messages API feature for slow custom tools, to an agent that uses `claude-opus-5` on Amazon Bedrock (bedrock-runtime).

**Priya:** Our client goes through Converse. Can it stay that way?

**Tomás:** Not for this feature. On bedrock-runtime, async tools work through InvokeModel only, and they aren't available in AWS GovCloud.

**Priya:** Is Bedrock our only option?

**Tomás:** No. They're also stable on the Claude API, Claude Platform on AWS and Microsoft Foundry, and on Claude Models on Google Cloud, whether Anthropic managed or Google managed.

**Priya:** Walk me through one call to our indexing job.

**Tomás:** Claude sends a `tool_use` block for it. We start the job and reply with a `tool_result` block that has `status: "running"`. Claude can then make other calls and talk to the user before it waits or ends its turn. When the job returns its output, we send that in another `tool_result` block, and Claude answers.

**Priya:** So one call has two results. What do we name them in the code?

**Tomás:** The one in the `user` message right after the call is the first result. Anything we send afterward for that same call is a late result.

**Priya:** What if we want to report that the job is halfway done?

**Tomás:** Then we send a late result that still has `status: "running"`. That is a progress update. "First" and "late" describe when a result is sent, and "running" describes a result that leaves the call open.